Moving a single legacy module to another technology, with proof of behavioral equivalence, is a distinct job in Anthropic's Code Modernization plugin for Claude Code. The user names a system and may also name a module and a target stack, following the hint `<system> [module] [target-stack]`. Each run covers one module, treated as a vertical slice of the strangler fig, and the new code and its tests land under `modernized/$system/$module/`. The command that does this is `modernize-transform`, found in the claude-plugins-official repository on GitHub.